Deciding what should run is one job, deciding where is another, and doing the task is a third. Claude Managed Agents (beta) gives each its own concept. The model, system prompt, tools, MCP servers and skills together form the agent. The setting for where the work takes place is the environment. The live instance that carries out one specific task inside that environment and produces outputs is the session.